A librarian testing Farid's chat application sees a bare pop-up that says "Enter your username." Three servers are connected, and she can't tell which one is asking, why it asks, or how to refuse.

Farid's application is a Model Context Protocol (MCP) client, and the pop-up is an elicitation request, the way an MCP server asks the user for information through the client. MCP version 2026-07-28 sets these expectations for clients:

- They MUST clearly indicate which server is requesting the information.
- They SHOULD implement user approval controls.
- They SHOULD let users decline elicitation requests at any time.
- They SHOULD make clear what information is being requested and why.

The protocol mandates no particular interface pattern, so Farid chooses the layout. He adds the server's name to the dialog, states what is requested and its purpose, and includes submit, decline and cancel buttons.